Work on a file often stretches over more than one day, so it helps when an assistant's conversation is still there on return. A user who closes the sidebar can open it again the following day and resume from the same point, typing or speaking. This works because conversations persist with each file in Claude for Microsoft 365, Anthropic's add-ins for Excel, PowerPoint, Word and Outlook.